Customers of a plant nursery describe sick houseplants in a help form. Most cases are overwatering or too little light, while a few involve confusing mixes of symptoms. Paying for a top Claude model on every message seems wasteful, but the developer worries about those few.

Claude's advisor tool fits a workload of mostly routine cases with a few hard ones. A cheaper model, called the driver, handles the traffic and consults the advisor on the difficult cases.

The pattern depends on a cheap signal that gates the consult. The nursery's form has a checkbox for "I already tried the usual fixes," which could serve as one. Without such a signal, the driver has to spot hard cases by itself, and that is the reason to skip the advisor tool or treat it with caution. As a multi-model design it is a cost-for-intelligence tradeoff, so it should be checked against an eval.